The minimum cacheable prompt length in prompt caching sets how long a prompt must be before a Claude model caches it, and the value differs by model. Claude Haiku 4.5 needs 4,096 tokens, while Claude Haiku 5.5 needs 512. The higher threshold mattered in Anthropic's internal set of 79 scripted agent tasks, run as Claude Managed Agents sessions. There, Claude Haiku 4.5 left 80% of its requests uncached, and every one of those had a prompt of about 4,100 tokens or fewer.